Five minutes is the timeout that a developer chose for the upload script of a subtitle-translation service. The script writes the reviewers' findings to the bucket, polls until Anthropic's request is marked finished, and exits with an error when time runs out. It keeps failing.

Nothing has to be broken for this to happen. In Enterprise Frontier Safeguards (beta), the request is a Safety Case and the findings are its response file, written to `review-responses/<case_id>.json` on Amazon S3. Anthropic checks that prefix on a schedule, so `status.type` in the Safety Case file can remain `open` for a while after the write. The time to allow is a day.

The script should therefore finish after the upload and leave the status check to a job on the following day. Only a case that is still `open` at that point calls for checking the file's validity and replacing it.